**Q: I want managers to approve requests inside Zoom chat. Am I right that the usual design is a card with buttons, followed by a notification once someone decides?**

That matches the approval workflow pattern in the Zoom Team Chat skill (`build-zoom-team-chat-app`), part of the partner-built Zoom plugin for Claude. The skill writes it as five stages:

```
Request → Send card with buttons → User clicks → Update status → Notify
```

A request comes in, a message card with buttons is sent, and a user clicks one. Your summary skips one stage: the status is updated after the click and before the notification goes out. The skill lists button actions as a feature of the Chatbot API, which sends messages as a bot identity.